An `import` block brings an existing object into Terraform state, which makes it the repair tool after the Anthropic Terraform provider hits a failed create or an apply is interrupted. Check first whether the object exists. If it does, import it, using the import ID shown on the resource's Terraform Registry reference page:

```hcl
import {
  to = anthropic_workspace.research
  id = "wrkspc_01AbCdEf23GhIj"
}
```

Skipping the import is risky, since the following `terraform apply` can fail or create a duplicate.